Print jobs at an online sticker shop are created by an assistant built on the Claude API. The function behind it needs a whole-number quantity and a finish chosen from a fixed list. To be safe, the developer has written a layer of checks that rejects any arguments not matching the declared shape, and would prefer a guarantee from the platform.

Strict tool use is the Claude Platform feature for this. A tool's input shape is described with JSON Schema, and strict tool use enforces JSON Schema compliance on the inputs Claude produces for the tool. The developer's part is to express the quantity and finish rules in the tool's schema and apply strict tool use to it.

The SDK tool runner, in beta, is a separate feature: it automates the agentic loop and error wrapping, and provides type safety and validation.